**Quickest way into plan mode in Claude Code? And will it ask for approval first, like it used to?**

Type this at the prompt:

```
/plan
```

Claude Code 2.1.0 (January 7, 2026) added `/plan` as a command shortcut that enables plan mode directly from the prompt. The approval step you remember went away in the same version: the release removed the permission prompt shown when entering plan mode, so users could enter plan mode without approval. That removal concerned entering plan mode specifically. If you are still prompted on entry, or `/plan` isn't recognized, run `claude --version` to see whether your installation is older than 2.1.0.